Reconnecting to a Claude Managed Agents session with async tools (beta, header `managed-agents-2026-04-01`) requires reading the tool calls in the event history rather than skipping them. A call can wait on the client while its thread is `running`. For that reason the latest idle event might not list every call that needs an answer, and a client that relies on that event alone can miss a waiting call.